**Q: I thought every Claude Code option lived in some settings.json. Why do people keep mentioning `~/.claude.json`?**

Most options do live in a settings file, but a short group of keys does not. Claude Code keeps those keys in `~/.claude.json` instead, and the Claude Code settings reference gives them the scope `Global config`. Watch the path: `~/.claude.json` is a different file from `~/.claude/settings.json`, which is the user settings file.

The settings reference lists each key that Claude Code reads from a settings file along with this smaller group, so check a key's scope before you edit anything. For example, `autoConnectIde` and `autoInstallIdeExtension` are both `Global config` keys, so they belong in `~/.claude.json`.